**Workload authorization grants on Anthropic managed Google Cloud: yes or no?**

No. Workload authorization grants (beta) aren't available on Claude Models on Google Cloud (Anthropic managed). Two other features carry the same flat "not available" status on this offering: MCP tunnels and linked billing (beta).

Take care with the similar MCP names. The MCP connector (beta) is available on Claude Models on Google Cloud (Anthropic managed), while MCP tunnels are not, so check which of the two your design actually uses. If a feature you need appears on neither the supported nor the unsupported list, ask your Anthropic account representative whether it's available.